**Q: I installed the TRES Finance plugin for Claude Code. Do I have to know a report's name before it can help me pick an export?**

No. The plugin's `tres-report-advisor` skill exists to recommend the right TRES Finance report for a user's question. It is written to trigger when someone asks which report to use, what report contains certain data, or how to get specific information out of TRES, and also when someone compares two reports. Describing a goal without naming any report is enough too. The skill's own examples are "month-end close", "auditor needs proof", "tax filing" and "reconciliation". Its listed trigger phrases include "which report", "how do I export", "where can I find" and "what's the difference between".